Who supplies the safety and data commitments when Claude is used through Microsoft Foundry? Anthropic does, and its data use terms (https://www.anthropic.com/legal) bind the customer as well. Toward Microsoft, Anthropic's role is called an independent processor. Teams that carry HIPAA or data retention requirements have a step to finish first: they should check how Claude in Microsoft Foundry handles data, and do so ahead of sending any.